**I swapped in a new Claude Desktop SSH settings folder. Can I `rm -rf` the `/etc/claude-desktop-ssh.old` directory right now?**

Not yet. If `ls -ld /etc/claude-desktop-ssh.old` shows that it isn't a link, work through these steps as root.

1. Close the folder to other accounts:

```bash
[ ! -L /etc/claude-desktop-ssh.old ] && chown root:root /etc/claude-desktop-ssh.old && chmod 0700 /etc/claude-desktop-ssh.old
```

2. Unmount whatever this command lists, because removing the folder would otherwise empty those mounts:

```bash
grep ' /etc/claude-desktop-ssh\.old' /proc/self/mountinfo
```

3. Once you no longer need the folder, and only after the host's next restart, delete it:

```bash
rm -rf -- /etc/claude-desktop-ssh.old
```